"We created the new area yesterday and never touched its settings. Is it blocked, or is it wide open?" The question came from a developer building a plant-identification app on the Claude API, minutes before a demo.

It is neither. The new area is a workspace, the unit Claude Platform uses to separate projects, environments, or teams inside an organization. When nobody has set spend or rate limits on a workspace, its limits match the organization's limits. The plant app's requests can therefore run up to the organization's ceiling, and that ceiling always applies.

If the demo workspace should stay smaller than that, someone has to set a cap in the Claude Console: a monthly spend limit at `platform.claude.com/spending/spend-limits`, or rate limits at `platform.claude.com/spending/rate-limits`. Such caps can lower what the workspace may use, but they cannot push it above the organization's limits.